`https://github.com/anthropics/anthropic-sdk-<language>` is the address pattern shared by every Anthropic SDK repository for Claude Platform. The placeholder takes one of eight values, one per supported language: `python`, `typescript`, `java`, `go`, `ruby`, `csharp`, `php` and `rust`. C# is the one whose suffix is spelled differently from the language's usual name, so its repository is:

```
https://github.com/anthropics/anthropic-sdk-csharp
```